Claude Code accelerated test development in the pilot at telemedicine provider Medgate, according to Anthropic's case study. Writing test cases became 80% faster, API testing improved by 50%, UI testing by 30% and refactoring tests by 70%. The study says this ensured that test coverage met medical device standards while reducing manual effort. Refactoring cycles that once took days were cut to hours.